A real-estate software team estimated the cost of an agent that enters listings into a desktop program by counting only prompt text. The actual bill came in higher, and they want to know what they missed.

The computer use tool follows standard tool use pricing, and several items consume tokens. Declaring the tool carries definition overhead, about 4,500 input tokens for `computer_toolset_20260801` with default members. Screenshot and zoom images returned in tool results are billed as image input. Tool execution results sent back to Claude count as well. If the agent also uses the bash or text editor tools, those have their own token costs.

Two mechanisms replace guesswork. The `usage` field of a response reports the exact count for that request, and the token counting endpoint estimates it in advance. The team can estimate a typical request first and then compare it with `usage`.